The `k12-lesson-plan-creation` skill from Anthropic tells Claude to send its clarifying questions and its draft offer together as one structured-question round. The draft offer is the question asking whether the teacher wants the full lesson packet or a quick draft first. It stands as its own question and does not count toward the skill's limit of 2 clarifying questions. When nothing needs clarifying, Claude asks the offer alone. A second round is allowed only when the teacher's answers still don't say what the lesson teaches.